Two limits apply to the card used in each purchase that Claude Duet completes with Shopify's wallet, Shop Pay. It is tied to the amount the user approved, and it doesn't work for any other purchase. A second order, even for the same item, is paid with a different card. This single-use payment method is called a one-time card. Pro and Max subscribers in the US encounter it in the Claude Duet research preview.